**Q: Compaction fired three times in my run. Which summary do I check for retained details?**

The last one, because it covers the most history. Compaction on the Claude API (the `compact_20260112` context edit, beta `compact-2026-01-12`) replaces older conversation with a model-written summary each time context crosses the trigger, so a long agent run can produce several summaries.

If your own harness logs each compaction as an event with its summary, as the Claude Cookbook's Python example does, take the final entry:

```python
compaction_events = [e for e in compaction_run.events if e["kind"] == "compaction"]
if compaction_events:
    last_ev = compaction_events[-1]
    summary_text = last_ev["summary"]
```

Here `compaction_run.events` is the harness's own log, not an API field. The check on `compaction_events` skips runs where compaction never fired.